**All I saved from a failed Claude API call is the JSON error body, no headers. Is that enough to open a support ticket about it?**

Yes, the body has the identifier you need. Error response bodies include a `request_id` field, which holds the same value as the unique `request-id` header that comes with every Claude API response. It looks like `req_018EeWyXxfu5pfWkrYcMdjWG`. Put that value in your ticket, since it helps Anthropic support resolve an issue with a specific request quickly.

On Claude Platform on AWS, responses carry two IDs. The Anthropic `request-id` is the secondary one there, yet it remains the one for Anthropic support tickets. The primary one, `x-amzn-requestid`, is for CloudTrail lookups.